The concept-map template of the Playground plugin's playground skill places two limits on the prompt that the playground generates for copying. In its words: "Only include edges the user drew. Only mention concepts they marked as fuzzy or unknown in the explanation request." An edge is a relationship between two nodes on the canvas, and fuzzy and unknown are two of the three knowledge levels, the third being Know.